Pinning the Anthropic SDK means fixing its version at the place where it is installed, so that a later install does not upgrade it. Applications that call Claude models numbered 4.6 or lower on Amazon Bedrock through the SDK should keep the version they run today and pin it. The latest SDK defaults to API version `2026-10-21`, which those models do not support on Bedrock, and requests sending it can return a 400 error.